**Turning research findings into a shareable Miro board**

Competitors, user feedback, market trends and prior art are all subjects that Claude can research and then present visually for a team. The output goes onto a new Miro board, arranged as diagrams, sticky notes, tables, docs and images and ready for sharing. This workflow relies on the Miro connector from the claude.com marketplace, which connects Claude to Miro.